Tomás runs a small pottery studio. In one week he sells mugs, books private lessons, organizes a glazing evening, looks up which customers have come before and fixes a typo on his sign-up form. He is tired of hunting through menus and would rather say what he needs.

The Wix connector for Claude is described in its Claude marketplace listing as handling this work "all just by asking the chat." The listing names five kinds of task: selling products and taking payments, scheduling appointments, managing events, keeping track of customers, and updating content and forms. Each item in Tomás's week falls under one of them. The listing also says the business is run from the same place where the website is created or published. He would begin by choosing "Add to Claude" on the Wix listing.